**My Zoom Windows Meeting SDK app calls SDKAuth and then nothing seems to happen. How can I tell whether the SDK is calling my auth listener at all?**

Put a log statement on the very first line of `onAuthenticationReturn(AuthResult ret)`, the callback that reports the authentication result. This check comes from the Windows Meeting SDK authentication guide in the partner-built Zoom plugin of Anthropic's knowledge-work-plugins repository:

```cpp
void onAuthenticationReturn(AuthResult ret) override {
    std::cout << "*** CALLBACK RECEIVED ***" << std::endl;  // First line!
    // ... rest of code ...
}
```

If "CALLBACK RECEIVED" never appears, the guide's diagnosis is that the app needs a Windows message loop. Its own waiting code processes messages with `PeekMessage`, `TranslateMessage` and `DispatchMessage`, and its flow sequence marks message processing after `SDKAuth` as critical.